**Briefing for In-House Legal Teams: From Findings to Approval Routing**

**Subject:** The action-oriented parts of /review-contract, a skill in Anthropic's Legal Productivity Plugin, found in the anthropics/knowledge-work-plugins repository on GitHub.

**What the report tells a team to address.** Three sections of the skill's output format point toward action. Key Findings gives the top 3-5 issues and attaches severity flags to them. Negotiation Strategy covers the recommended approach, the priorities and the concession candidates, which are issues that improve the organization's position but can be conceded strategically. Next Steps lists the specific actions to take.

**What depends on a connected system.** Approval routing is handled separately, in Step 8 of the workflow, named CLM Routing. CLM stands for Contract Lifecycle Management. The step applies only if a CLM system is connected via MCP. Without that connection, the skill's instruction is short: "If no CLM is connected, skip this step."

**What the routing step covers.** With a CLM system connected, the skill directs Claude to produce the following.

| Task | Basis or examples |
|---|---|
| Recommend an approval workflow | Contract type and risk level |
| Suggest a routing path | Standard approval, senior counsel, outside counsel |
| Note required approvals | Contract value or risk flags |

**The practical difference.** Key Findings, Negotiation Strategy and Next Steps belong to the output format whether or not a CLM system is present. The workflow recommendation, the routing path and the note on required approvals in Step 8 are conditional on the connection.